Optiver's May pilot tested agent-built exchange connectivity on a single exchange connection. The trading firm ran Claude Code with Claude Opus 4.6 and then Opus 4.7, inside a Python framework of its own. Agents received the exchange's protocol specification along with tools to build the component. What they produced was checked against captured message traffic and non-production tests, and engineers reviewed it before exchange certification.